**Same Claude apps gateway policy, but some users' Claude Desktop Code tab won't start while others' starts and ignores our `code` settings. What explains the split?**

This pattern appears when the policy has a `desktop` key and Claude Desktop is 2.9939.2 or later, but the session machine's Claude Code managed settings don't name the gateway, or the machine doesn't reach it over HTTPS on a private network. The outcome depends on the connection and on the Claude Code version that Claude Desktop bundles:

* **HTTPS, bundled v2.1.296 or later:** the Code tab doesn't start, and the reply to the user's prompt gives the reason.
* **HTTPS, earlier bundled version:** the tab starts without the `code` settings, and the session gives no indication.
* **Plain HTTP:** the tab starts without the `code` settings on any bundled version.